`anthropic-workspace-id` is a Claude API response header that carries the ID of the workspace that the request's API key or access token resolved to. Reading it shows which workspace the request counted against. Organizations can set spend and rate limits for each workspace, and this header ties a given response to one of those workspaces.